An artifact that seems to prove something ephemeral "can be studied, mapped, and understood through careful attention" is the intended effect. Reaching it means accepting the paradox of applying analytical visual language to ideas about human experience. The piece is anchored by subtly placed simple phrases or details and a limited, cohesive color palette. Anthropic gives Claude these instructions in canvas-design, a skill in the anthropics/skills repository on GitHub.